A startup's chief executive wants an unflattering review taken offline because it shows screenshots of the product. When in-house counsel hesitates, he asks whether anyone has ever really been punished for an overreaching removal request.

The takedown skill in the ip-legal plugin of `anthropics/claude-for-legal` speaks to this in its loud gate, the warning that runs before a DMCA takedown notice is delivered. After noting that 17 U.S.C. §512(f) creates liability for knowing material misrepresentations, the gate says people have been sued, and have lost, for bad-faith takedowns. It cites three cases:

- *Lenz v. Universal*, 801 F.3d 1126 (9th Cir. 2015)
- *Online Policy Group v. Diebold*, 337 F. Supp. 2d 1195 (N.D. Cal. 2004)
- *Stephens v. Clash*, 796 F.3d 281 (3d Cir. 2015)

The skill also requires that any case or statutory citation included in its output be verified on a legal research tool.